**Latest scan flags, multi-tenant environments, and non-interactive sessions**

To keep the latest flags and capabilities available for Endor Labs security scans, one Claude Code plugin retrieves the current scan options from Endor Labs documentation. The same plugin has special handling for non-interactive sessions and for multi-tenant environments. Both behaviors are described for the setup skill of the Endor Labs Agent Kit, which onboards users to endorctl, the Endor Labs CLI.